A backend engineer has been asked how much work it would take to move her company's product from one model provider to another. She is looking for an account from a team that has done it.

Praxis AI, an education company that creates AI digital twins of professors, described such a move in Anthropic's case study. Praxis discovered Claude through the Amazon Web Services (AWS) Generative AI Accelerator program, and Claude was available through the Amazon Bedrock API. The change was small because Praxis had already built its own LLM switcher, a component for changing which large language model it uses. CEO David James Clarke IV recalled, "We developed an LLM switcher, and all we had to do was switch our default from OpenAI's GPT-4 to Claude 3.5 Sonnet and it worked like a charm."